"api: This tool call was stopped before it finished. Its outcome is unknown." is what the conversation history holds after Anthropic's Python async tool loop for the Claude Messages API cuts short a background test run of the `api` package. The text names the work first and then says that its outcome isn't known. It travels in a `tool_result` block that points to the original call through `tool_use_id` and ends that call with a status of `failed`:

```python
{
    "type": "tool_result",
    "tool_use_id": tool_use_id,
    "content": "api: This tool call was stopped before it finished. Its outcome is unknown.",
    "status": "failed",
}
```